**My role on Claude Platform on AWS has one policy: the Zero Data Retention (ZDR) lockdown that denies `CreateBatchInference` and `CreateFile`. I figured everything else would be allowed automatically, but the role can't call `POST /v1/messages`. Why?**

A Deny-only IAM policy grants no permissions at all. It removes actions and never implies that the remaining ones are allowed, so your role currently has nothing authorizing `aws-external-anthropic:CreateInference`, the action behind `POST /v1/messages`.

Keep the lockdown and attach an Allow policy next to it. One option is the AWS managed policy `AnthropicInferenceAccess`, which applies to `Resource: "*"`. Another is a custom single-workspace synchronous inference policy that allows `CreateInference`, `CountTokens`, `GetModel`, `ListModels` and `GetWorkspace` on the workspace ARN. With either pairing, synchronous inference is available while batch creation and file upload stay blocked on the locked workspace.